**`error.details.error_code`**

`error.details.error_code` is the field in the response body where the beta Claude Messages API (`POST /v1/messages`) reports its specific error codes. Values include `mcp_server_name_invalid` with HTTP status 400 and `thread_not_found` with HTTP status 404. These codes exist in addition to the general HTTP errors, which any method can also return.